Late in testing, a freelance engineer finds that his budget-chart widget for a small nonprofit fails while parsing the first content item of a tool result. His server code serializes valid JSON, so he cannot see where the bad text comes from. The symptom table in the payload-budgeting reference of the `build-mcp-app` skill (mcp-server-dev plugin, anthropics/claude-plugins-official) covers this case. When an MCP app widget shows a JSON parse error on `content[0].text`, the likely cause is a result over the host's size cap. The host, meaning the chat application such as Claude Desktop, swapped his JSON for a file-pointer string, so the widget is parsing that string. The fix lies in shrinking the result, which the reference suggests capping at about 130KB.